Comparing how widely a team has adopted Claude with how many tokens it consumes draws on two APIs: adoption, engagement, usage, and cost reports come from the Claude Enterprise Analytics API, while token usage and cost reports come from the Usage and Cost Analytics API. A single scope on the Enterprise Admin API key authorizes reading from both, and its name is `read:analytics`.